**How often should I prune screenshots, and how many should I keep?**

A reasonable default for a computer use agent on the Claude API is to prune every 25 turns and retain the last three screenshots. Pruning means removing older screenshots from the history you send, and it should take out several at once. Deleting the oldest image on each turn looks tidy, but it invalidates the prompt cache on every turn.

Two caveats apply. Requests with more than 20 images have a stricter width and height limit per image, so if your screenshots exceed it, prune often enough to hold the count at 20 or fewer. On models with preserved thinking, prefer on-demand compaction (beta), because pruning invalidates later thinking blocks.